Claude in Chrome had stated limits when Anthropic announced the Claude Cowork side panel on August 12, 2026. The extension did not yet run on other Chromium browsers or on mobile. Working with files on the user's computer, or with other applications, still required the Claude desktop app.